To save setup time, a freelancer wants to try his domain renewal agent on his everyday browser, logged in to the registrar, on a laptop connected to a client's network. It uses `claude-sonnet-5-6` with the Python SDK's browser toolset, which is in beta.

Until the safeguards exist, only a throwaway browser is appropriate. The next action of `claude-sonnet-5-6` depends on the pages it reads. A page, or text injected into one, can attempt to reach internal services, pull files off the host, or trigger actions with real effects.

Six steps come first: write a URL policy for `navigate`, intercept requests in the driver (the code that operates the browser), put egress policy on the container, confine uploads and downloads or leave uploads off, gate consequential actions with `confirm`, and isolate the browser host in a dedicated container or VM per session. The TypeScript SDK's toolset needs the same six.